**Q: What does "Build for rebuilding" mean?**

A: It is Rule 4 of the five in "The Claude Code guide for startups," published August 20, 2026, and drawn from interviews with more than a dozen fast-growing companies. The premise is that model capability keeps shifting underneath these teams, so the featured startups treated very little as permanent. AI is often at the heart of both what they build and how they build it. According to the guide, they discarded groundbreaking features and critical scaffolding the minute those became sunk costs. It also reports that many of these organizations saw the constant rebuilding as part of their competitive advantage.